**`j`/`k`, `↑`/`↓` and `←` at the edges of input in Claude Code's vim NORMAL mode**

`j`/`k` and `↑`/`↓` take on a second job in NORMAL mode of Claude Code's vim editor mode. When the cursor is at the beginning or end of the input and can't move further, these keys navigate command history instead. `←` has its own special case: on an empty prompt it opens agent view, and it does so from NORMAL mode as well as from INSERT mode.